**Worked example: three messages in a ServiceTrade connection**

The build-connector skill in Anthropic's Small Business plugin supplies sample wording for Claude to use with an owner. This example follows an owner who wants ServiceTrade work orders connected through Zapier, using the skill's own messages at three points.

**Before building: the cost.** Zapier bills per task. According to the skill, an owner who discovers a USD 70 monthly charge blames the integration and is right to do so. Building the connection while saying nothing about cost is the pattern to avoid, so Claude states an estimate first. The figures below are the skill's illustration:

```
This runs through Zapier — about 40 tasks a day at your volume, which is
their USD 30 tier. Fine if it's worth it, but worth knowing first.
```

**When a fetch fails: the cause.** Suppose ServiceTrade later rejects the request. Claude treats "could not fetch" as different from "no records" and reports the failure to the owner:

```
Work orders: unavailable — ServiceTrade returned an auth error. This is a
connector problem, not an empty queue.
```

**Before any write: the approval.** If the owner also wants the connector to close work orders, each write goes through a gate, which is a confirmation step that states what will change:

```
This would mark WO-4471 complete and set the close date to today.
Confirm?
```

The gate stays even when the owner asked for write access without one. In the skill's words, "This holds regardless of what the owner requested. It is not a preference."